**I'm writing error handling for MCP servers that Claude Code skips. What values can the error's `type` have, and what if I get one I've never seen?**

In the `system/init` event of a `claude -p` run with `stream-json` output, `mcp_server_errors` lists the `--mcp-config` entries that config validation skipped. Each entry has `name`, `type`, and `message`, and `type` is a skip category such as:

- `unknown_type`
- `url_missing_type`
- `invalid_config`
- `reserved_name`

These four are examples and not a closed set. When your code meets a value it doesn't recognize, treat it as a generic skip. A default branch that reports the entry's `name` and `message` handles that case, and the affected server is absent from `mcp_servers` whatever the category.